A bug-triage bot built on Claude Managed Agents has a custom tool named `linear_graphql` declared on its agent. The developer now needs the server-side TypeScript that notices when the agent wants Linear data, makes the request with the server's key, and sends back the answer.

That code belongs in the orchestrator, the process reading the session's event stream:

```ts
for await (const event of stream) {
  if (event.type === 'agent.custom_tool_use' && event.name === 'linear_graphql' && event.evaluated_permission === 'allow') {
    const result = await linear.request(event.input.query, event.input.vars) // host's key
    await client.beta.sessions.events.send(session.id, {
      events: [{
        type: 'user.custom_tool_result',
        custom_tool_use_id: event.id,
        content: [{ type: 'text', text: JSON.stringify(result) }],
      }],
    })
  }
}
```

The condition checks the event type, the tool name and an `'allow'` permission; `'ask'` and `'deny'` are handled differently. Arguments come from `event.input`. Setting `custom_tool_use_id` to `event.id` ties the result to the call, and the result travels as JSON in a text block.